Claude Mythos 5 shares its specifications and pricing with Claude Fable 5, whose figures include a 1M context window, 128K max output and $10 / $50 per million input / output tokens. Purpose and access set it apart. Anthropic offers Claude Mythos 5 separately for defensive cybersecurity workflows, and only to organizations verified through its verification programs, of which the Cyber Verification Program is one example.